**Updated Data Retention Period in Anthropic's Privacy Policy (2025)**

The Updated Data Retention Period was one of the Anthropic Privacy Policy changes announced for September 28, 2025, whose effective date later moved to October 8, 2025. It stated that if a user chooses to allow Anthropic to use their data to improve Claude, Anthropic retains that data for 5 years. Feedback shared with Anthropic, for example through the thumbs up/down button, falls under the same 5-year period.